**When is `egress.gateway.apiServerPort` actually needed? I left it out of our self-hosted Claude Managed Agents values and want to know if that's safe.**

Check the port of your cluster's API endpoint to find out:

```bash
kubectl get endpoints kubernetes -n default
```

The output shows the endpoint's addresses and port. If the port is 443, you don't need to add the setting. For any other port, set `egress.gateway.apiServerPort` in `cma-values.yaml` when you switch sandboxes to `gateway` mode, where they reach the internet through the `cma-egress` proxy.

One kind of cluster is an exception. Where Amazon VPC CNI enforces network policy, `apiServerPort` stays at `443`. Such a cluster also needs the `CLUSTER-IP` from `kubectl get service kubernetes -n default` added to `apiServerCIDRs` as a `/32`.